Two engineers on a home-renovation estimator built on Claude Sonnet 5.5 disagree about whether their history-handling rewrite helped. One tested it on kitchen jobs, the other on roofing jobs, and the numbers don't line up.

Claude Sonnet 5.5 has preserved thinking: each `thinking` block's `signature` records the system prompt, tools and messages before it. Editing earlier turns either fails the request (`error`) or loses the later reasoning (`drop_block`).

Because the project has an eval, the three-arm protocol can settle the argument. It treats the migration as an A/B/C experiment on one frozen set of inputs. Arm 1 is today's harness, the code that builds each request, with its existing score. Arm 2 is that harness with `drop_block` set in the eval runner's configuration, never in production code. Arm 3 is the fixed harness, again with `drop_block`. Both engineers then read results from the same renovation conversations.